# How to install the Claude Code VS Code extension when the install link fails

The Claude Code extension for VS Code can be installed from an install link that opens your editor. When clicking the link does nothing, work through these steps in order.

1. **Let the browser open the editor.** If the browser asks whether it may open your editor, allow it.
2. **Search from inside the editor.** Press `Cmd+Shift+X` on a Mac, or `Ctrl+Shift+X` on Windows or Linux, and search for "Claude Code".
3. **Install from a file if the search finds nothing.** When the Claude Code extension isn't listed, download the `.vsix` file for your platform from Open VSX at https://open-vsx.org/extension/Anthropic/claude-code. Open the Command Palette and run **Extensions: Install from VSIX**.

Once the extension is installed, look for the Claude icon. It has two homes: the top right of the editor and the Activity Bar on the left. The icon at the top right appears while a file is open, so open any file before deciding that it's missing.

If the icon still doesn't show, open VS Code's **About** dialog and confirm that VS Code is version 1.94.0 or later.

For an extension that is installed but isn't working, the first remedy is to update it in VS Code's Extensions view and then reload. Open the Command Palette with `Cmd+Shift+P` (Mac) or `Ctrl+Shift+P` (Windows/Linux) and run **Developer: Reload Window**.